Amara is debugging a Model Context Protocol (MCP) server whose tool calls occasionally fail, and she needs a record of what it was doing. She considers sending diagnostic messages to the client through the protocol as `notifications/message`.

Those messages belong to the MCP Logging feature, which specification revision 2026-07-28 deprecated (SEP-2577). Logging remains fully functional during the deprecation window, but new implementations should not add support for it.

The revision suggested two alternatives. A server running over the stdio transport can write its logs to `stderr`. The other option is to use OpenTelemetry; the same revision also documented OpenTelemetry trace context propagation conventions for the `_meta` keys `traceparent`, `tracestate` and `baggage`. Amara's server runs over stdio, so she directs her diagnostic lines to `stderr` and skips protocol-level logging.